Mei, a mobile developer, has already registered Sentry's hosted MCP server with Claude Code, and the server list keeps telling her it needs authentication. She has searched for a place to type her Sentry password into the terminal and found none.

The sign-in for an OAuth-protected MCP (Model Context Protocol) server happens in the browser, and Claude Code launches it from the MCP panel. Mei starts a Claude Code session and types:

```text
/mcp
```

She picks `sentry` from the list of servers, presses Enter, and chooses `Authenticate`. Her browser opens on Sentry's sign-in page, where she approves the connection. When she returns to Claude Code, the status of `sentry` has changed to connected. A different OAuth service works the same way, with its own server name selected in the list.